**The audit multiple depends on how stale the prompt is**

The audit multiple describes how much a prompt audit, a review that clears dated content from a Claude prompt, recovers in a migration. It is not a constant. One measured migration had two arms. The harder arm used a heavily dated, extended prompt, and auditing it recovered more than ten times the gap. The milder arm contained lightly planted cruft and measured about 2×. The multiple scales with the datedness of the prompt.